`client.beta().files()`, `client.files()` and `client.beta().sessions().resources()` divide the Managed Agents file calls among themselves in the Anthropic Java SDK:

- `client.beta().files()` provides `upload` and `list`.
- `client.files()` provides `download`, and its path has no `beta()` step.
- `client.beta().sessions().resources()` provides `add`, `list` and `delete` for resources, the items attached to a session.

Two of these namespaces have a method called `list`. The first lists files, and the third lists a session's resources.